In a long Claude API session, earlier turns can be swapped server-side for a model-written summary. Producing that summary is a generation like any other output, so the latency question is which turn, if any, absorbs the delay. The model afterwards reads the summary in place of the original turns, which calls for an evaluation of how well it recalls them. This feature is called compaction.